Most product reviews contain no spam, so the test set for a marketplace's review filter on the Claude API is full of cases whose correct answer is "nothing to flag." The developer's parser returns an empty list when Claude says a review is clean. It also returns an empty list when the reply is blank or garbled.

The grader, the part of an eval that scores answers, must tell these apart. Asserting a negative is an answer. An empty, crashed, truncated or unparseable attempt is a failure to produce one. If both receive the same label, a runner that errors on every input scores identically to one that carefully found nothing. The risk shows up in detection, classification and retrieval evals, wherever "none" is a valid answer. The developer should credit "clean" only when the model actually stated it, and label missing answers differently.